**Pointing a runner at a cloud provider**

Switching a Claude Code self-hosted environment (public beta on Team and Enterprise plans) to a cloud model provider takes environment variables for one provider only, followed by a runner restart. They belong in the runner's environment, for instance its service unit or container spec, or, for on-demand runners, in the workload launched by the `spawn-runner` hook. Google Cloud's Agent Platform needs a project in `ANTHROPIC_VERTEX_PROJECT_ID`, a region in `CLOUD_ML_REGION` (such as `global`), and `CLAUDE_CODE_USE_VERTEX=1`. Amazon Bedrock needs a region in `AWS_REGION` (such as `us-east-1`) and `CLAUDE_CODE_USE_BEDROCK=1`.